A paralegal has just run a patent check on a new sensor and needs to find the saved memo for the supervising attorney.

The location depends on how the ip-legal plugin from Anthropic's claude-for-legal repository is set up. If matter workspaces are enabled and a matter is active, the `/ip-legal:fto-triage` skill writes its memo inside that matter's folder:

```
~/.claude/plugins/config/claude-for-legal/ip-legal/matters/<matter-slug>/outputs/fto-triage-<subject-slug>-YYYY-MM-DD.md
```

When a matter is active, the skill also appends a one-line entry to the matter's `history.md`. Otherwise the memo goes to the practice outputs folder, and the skill surfaces the path so the user can find it:

```
~/.claude/plugins/config/claude-for-legal/ip-legal/outputs/fto-triage-<subject-slug>-YYYY-MM-DD.md
```

In both cases the filename carries a slug for the subject and the date, so the paralegal can pick out the sensor memo by name.